`continue` inside `for block in tool_uses:` keeps one rejected call from aborting a Claude API turn in a Python manual tool loop. When a `tool_use` block has invalid input or a path that escapes the project root, the loop records an error `tool_result` for that block and moves to the next one. After the last block, history grows by two messages:

```python
messages.append({"role": "assistant", "content": response.content})
messages.append({"role": "user", "content": tool_results})
```

The assistant turn goes first, and a single user message then carries every entry in `tool_results`, errors included.